Someone planning a short-advice widget for a gardening site wants a rough sense of how response token counts grow as Claude is allowed to work harder. The relevant Claude API setting is effort, which controls how many tokens Claude spends on a response. Anthropic measured its five levels in three runs on Claude Opus 5.5, using a prompt that asked for a recommendation in under 200 words.

| Effort level | Output tokens |
| --- | --- |
| `low` | 468–495 |
| `medium` | 540–569 |
| `high` | 450–578 |
| `xhigh` | 655–722 |
| `max` | 3,352–6,835 |

The four lower levels all fell between 450 and 722 output tokens, while `max` reached the thousands. Counts depend on the prompt and the model, so the developer should send real gardening questions at each `output_config` effort level to get figures for the widget.